# Specific about the work, broad about the occasion

In the Agent Skills standard, the `description` in a skill's `SKILL.md` frontmatter is the primary mechanism an agent uses to decide whether to load that skill. An under-specified description leaves the skill unused when it would help, and an over-broad one activates it when it should not be used. A pair of descriptions for a CSV skill shows how a revision can fix the first problem.

The weak version reads `description: Process CSV files.` The improved version reads:

> Analyze CSV and tabular data files — compute summary statistics, add derived columns, generate charts, and clean messy data. Use this skill when the user has a CSV, TSV, or Excel file and wants to explore, transform, or visualize the data, even if they don't explicitly mention "CSV" or "analysis."

Each sentence of the revision does a separate job. The first adds precision about the skill's function by listing summary statistics, derived columns, charts and data cleaning where the original had a single vague verb. The second enlarges the set of situations in which the skill applies. TSV and Excel files join CSV, and the skill is declared relevant even when the user's request contains no explicit keyword such as "CSV." It also describes what the user wants to accomplish (explore, transform or visualize data), which is what the agent matches against.

A description like this governs activation only. Whether the skill then produces good outputs is a separate matter with its own evaluation. After a skill triggers reliably, the author's next step is to assess output quality by building test cases, grading what comes back and iterating.